**Why a package version change shows as one removal and one addition**

Changing the version of a package that an environment installs raises both `num_removed_packages` and `num_added_packages` by one in the Claude Compliance API feed, which counts distinct package specs. The totals on either side, `previous_num_packages` and `current_num_packages`, span every package manager, and the specs themselves are never recorded. In results from `GET /v1/compliance/activities`, these four counts belong to the `Packages` object, `type` `packages`, in the `updates` array of an `environment_updated` activity.